**How do I get my Bedrock settings from one laptop to the whole fleet?**

*I'm new to this. I filled in all the Amazon Bedrock settings in Claude Desktop on 3P on my own machine. We have a few hundred Macs and some Windows PCs. Do I have to repeat this on each one?*

No. The in-app configuration window (**Developer > Configure Third-Party Inference…**) can turn your settings into a file for distribution. Once the Bedrock provider, credentials and models are filled in, click **Export**. The output format depends on the platform:

- macOS: a `.mobileconfig` file
- Windows: a `.reg` file

You then push that file to devices with MDM, your mobile device management tooling. The machine where you built the configuration serves as the evaluation device.